A team lead at a logistics company wants an internal agent that tidies up shipment records, but her first design sketch is a sprawling list of features with no guiding principle. She needs a short checklist to judge it against.

The Claude Academy course "Claude with Amazon Bedrock" offers one, drawn from studying Claude Code and Computer Use. It names four qualities that successful agents share:

1. Focused tool sets running in loops: a few simple, well-defined tools, executed repeatedly.
2. Context gathered from the environment: tools that read the current state of the system.
3. High-value tasks with low error costs: complex work where a mistake causes no major damage.
4. Continuous evaluation: testing against real scenarios with defined criteria.

She can go through her sketch item by item, trimming the tool list, adding read tools, checking what a wrong edit would cost, and writing evaluation criteria.